**Q: I've shipped a few Zoom Meeting SDK apps, and I'm now triaging other people's. What should I request from them about the signature?**

Ask for two things, following the Meeting SDK triage intake in the partner-built Zoom plugin for Claude. The first is the signature generation code, which is server-side. The second is the set of payload fields that the code uses: `mn`, `role`, `iat`, `exp` and `tokenExp`. This request belongs to the intake's inputs step, where the developer supplies exact values and formats with secrets redacted, alongside `meetingNumber`, `passcode` / `password`, `userName` and `sdkKey`.